# Review: a team's draft onboarding steps for Claude Code

**Draft under review**

> 1. Install Claude Code with npm, using sudo.
> 2. Run `claude` in the same terminal. If the command isn't found, reinstall.
> 3. If the installer hangs in the office, keep retrying.

**Comment on step 1.** Please remove sudo. An npm install run with sudo, or a root-owned global npm directory, is the usual reason for EACCES / permission denied failures. I suggest making the native installer the default:

```bash
curl -fsSL https://claude.ai/install.sh | bash
```

It replaces the npm route when EACCES shows up, and because it bundles its own runtime, nobody has to worry about their Node version. For teammates who want to keep npm, document `npm config set prefix ~/.npm-global` and remind them to add that bin directory to PATH.

**Comment on step 2.** Reinstalling is the wrong fix. When `claude: command not found` appears right after an install, `claude` is already on PATH and the open shell just hasn't picked it up. Tell people to open a new terminal or run `source ~/.zshrc` (`source ~/.bashrc` for bash). On Windows, they close and reopen PowerShell.

**Comment on step 3.** A hang or failure behind a corporate network likely means the download host `storage.googleapis.com` is blocked, so the step should address that. Have people set the proxy before running the installer again:

```bash
export HTTPS_PROXY=http://proxy.example.com:port
```

Replace the placeholder with the office proxy's host and port. Add a fallback line as well: if the proxy approach is not possible, ask IT for the offline package.

**Verdict:** changes requested on all three steps.